**Q: Our organization just got verified for Claude Mythos 5.2. If we move over from Claude Fable 5.2, do we give up fast mode?**

Not as a feature: Claude Mythos 5.2 (`claude-mythos-5-2`) has fast mode in Messages API requests, as Claude Fable 5.2 does. Claude Mythos 5.2 has the same capabilities as Claude Fable 5.2 and is offered to organizations verified through Anthropic's verification programs, such as the Cyber Verification Program.

Before switching, confirm that your platform is among those listed for Claude Mythos 5.2 under fast mode availability, instead of assuming that the platforms match those of Claude Fable 5.2.